**Q: A built-in tool call on my Managed Agents session's primary stream has `session_thread_id` filled in. I assume I have to echo that back in my confirmation so it reaches the right subagent?**

No, clients do not send it back. On an `agent.tool_use` event in Managed Agents (beta, Claude API), `session_thread_id` is informational only. When it is set, the event was cross-posted from a subagent's thread so that the subagent's permission request shows up on the primary thread's stream. On a thread's own events the field is empty.

Routing works through the tool call's id instead. The server matches your `user.tool_confirmation` or `user.tool_result` to the call by `tool_use_id`. You can use `session_thread_id` to tell where a request originated, but your reply needs no copy of it.